A bookkeeper, tired of waiting for a month-end reconciliation, pastes last month's summary into the accounting assistant for comparison. Claude answers as though this month's run had balanced. The developer is puzzled, since the code sends results only in `tool_result` blocks.

The assistant runs on `claude-opus-5-6` with async tools on the Claude Messages API: the reconciliation got `status: "running"`, and its real result was still to come. Outside text can reach Claude in a `user` message too, such as a log that a user pastes or a message that the application relays. While a call is running, Claude sometimes treats such text as that call's result, even when the application uses only `tool_result` blocks for results.

Claude's reading of such text must not be what holds a risky step back. The supplier-payment function should check the reconciliation system's own record before acting.